**Can I put `transformations` on a PDF to stop Claude from resizing its pages?**

*I use `"oversized_image": "error"` on screenshots so that oversized ones get rejected. It would be handy on PDF uploads too.*

The `document` block in the Claude Messages API doesn't take the `transformations` field. PDF pages are rasterized, meaning converted to images, on the server, and you have no control over the resulting dimensions.

One related case does work: an image block nested within a document's content accepts `transformations` just as any other image block does. If you need coordinates for PDF content, rasterize the pages yourself, resize them to fit the model's limits, and send them as images.